`diagnostics.md`, the device diagnostics specialist's prompt in the support-desk example of Anthropic's single-agent-loop-kit, sets the content and length of the agent's report. For each error code, the agent is told to report "the code, what it means, and the fix." The prompt ends with two limits: "Keep it to five sentences and do not paste log lines." The file belongs to `app/`, the "before" system for the made-up company Tamberwick Home, which is there to be audited and should not be copied as a starting point.